Creating a branded short link, finding a link by lookup or search, reading click analytics, managing a custom domain and setting up a click webhook are all tasks that a person can hand to Claude after connecting one service. That service is Linkly, a platform for link management and analytics, and the work stays inside the Linkly workspace that the user has authenticated.